A dental-practice software vendor has written one function to flatten Claude token reports and is about to write a second, separate one for spend reports.

Most of the code can be shared, because rows from both endpoints of the Usage and Cost Analytics API on Claude Platform (beta) have the same three parts. `starting_at` and `ending_at` give the period covered. `group` holds every dimension, meaning each attribute you could break results down by, such as `model` or `workspace_id`. Dimensions that weren't listed in `group_by[]` are still present, set to `null`.

The third part, the metrics object, is where the function must branch. It is named `usage` on `GET /v1/organizations/analytics/usage` and `cost` on `GET /v1/organizations/analytics/cost`. Requests to either endpoint need the `anthropic-beta: analytics-usage-cost-2026-08-24` and `anthropic-version` headers.